**A state table for a turn indicator in Claude Managed Agents**

An interface that shows what an agent is doing can be driven by the event stream of a Claude Managed Agents (beta) session with live previews turned on. Previews are the `event_start` and `event_delta` events that announce an upcoming event and carry assistant text while it is generated. On a turn that completes normally, the order is fixed, so the table reads from top to bottom.

| Event | What the interface does |
| --- | --- |
| `session.status_running` | Shows that the agent is working |
| `span.model_request_start` | Notes that inference has begun |
| `event_start` | Creates an empty scratch entry for the announced `id` |
| `event_delta` (zero or more) | Appends `delta.content.text` under `(event_id, delta.index)` and redraws the running text |
| buffered `agent.message` | Finds the entry with the same `id`, throws the scratch text away and draws the message's own content |
| `span.model_request_end` | Closes any preview that is still open |

The last row matters most on turns that do not follow the table. After an error or an interrupt, the buffered `agent.message` may never come. `span.model_request_end` arrives regardless, so it is the dependable place to clear a half-written preview.

A connection that also previews `agent.thinking` needs one extra branch. When `event_start` announces an event whose `type` is `agent.thinking`, the interface can switch its label to "thinking has started", but it should not wait for text. No `event_delta` follows, and the buffered `agent.thinking` that concludes the preview is empty of thinking content.